When Claude streams a reply on Amazon Bedrock, the text does not come back as one finished block. A Python caller of `converse_stream` gets an initial response right away and then receives the answer as a series of events, each holding a small piece of it, produced while the model is generating. Those events come from a generator stored in the initial response under the `stream` key, so code reaches it as `response["stream"]`:

```python
response = client.converse_stream(messages=messages, modelId=model_id)
for event in response["stream"]:
    print(event)
```

In this snippet `client` is the Bedrock client and `model_id` is the Claude model's ID.